**Can I unpin a plugin once my rollout is done?**

*I chose a version of our org's plugin through the Claude Enterprise Plugins API. Now `served_version_pinned` is `true`. How do I flip it back to `false`?*

You can't. A pin, which fixes the version that members are served, is permanent on an organization-owned plugin. Three actions create one: choosing a version with `POST /v1/organizations/plugins/{plugin_id}` (what you did), an administrator choosing the version in claude.ai, or a member or administrator publishing the version into the plugin, once that publish goes through. What you can still do is move the pin. Any of those three actions pins the plugin again, either to the version it already serves or to a different one.